Heartbeat, backlog reconcile, SSE, the work-item force-stop on exit, and the `bash`, `read`, `write`, `edit`, `glob` and `grep` tools are all owned by the `ant` CLI in the self-hosted sandbox of the MongoDB Atlas cookbook for Claude Managed Agents. Each per-session container hands control to that CLI at startup through `ENTRYPOINT ["ant","beta:worker","run", …]`, working under `WORKDIR /workspace`. Both settings, along with a pinned version of `ant`, are declared in the sandbox's `Dockerfile`.